`slack_route_sig` is an HMAC that the Slack × Claude Managed Agents bridge in Anthropic's claude-quickstarts stores at kickoff, in `src/agent.ts`. It covers the session ID, channel and thread, and is keyed by a secret derived from `SLACK_SIGNING_SECRET`, which never leaves the bridge. Before posting anything to Slack, `src/managed-agents-webhook.ts` recomputes it and compares in constant time. The session ID is part of the signed text on purpose: metadata is readable by the same people who can forge it, so a signature over the route alone could be copied onto another session.